One part of an end-customer setup on Claude Platform sits outside the zero data retention promise, even after the company has accepted the terms and separated eligible traffic. To offer zero data retention (ZDR), a company sends an identifier on its end customers' Claude requests. The requests of an eligible customer can get ZDR on the covered models. The thing that the identifier refers to, the user profile, doesn't get it: ZDR never extends to user profiles themselves.